**I'm building a participant panel for a Zoom Video SDK Windows client with mute icons, a highlight on whoever is talking, and a little volume meter. Which events feed those?**

Each piece has its own callback on `IZoomVideoSDKDelegate`, according to the Zoom plugin's Windows delegate reference. Mute icons come from `onUserAudioStatusChanged`, which fires on mute and unmute. The speaker highlight comes from `onUserActiveAudioChanged`, which fires when the active speaker changes. For the meter, `onAudioLevelChanged` reports an audio level in the range 0-9, along with the user and a `bAudioSharing` flag. You may also want `onHostAskUnmute()`, which fires when the host asks you to unmute.

```cpp
void onAudioLevelChanged(unsigned int level, bool bAudioSharing,
                        IZoomVideoSDKUser* pUser) override {
    // Called when audio level changes (range 0-9)
}
```